**Q: My provisioning script looks up the workspace first and aborts on 404. It's aborting for a few of our Enterprise Grid workspaces. Should it?**

Not necessarily. In the Claude Tag API (beta, Claude Enterprise organizations only), a workspace that you own only through a Slack Enterprise Grid returns `404` until it's set up. That covers filtering List Slack Workspaces by its Slack ID, listing its channels, and looking up a channel in it that isn't set up.

Set Up Slack Channel still works for a channel in such a workspace, and it also sets up the workspace with no settings. From then on the API treats it like any other workspace. A `404` on a lookup can also mean that the workspace isn't yours.